What are the choices when Claude Opus 5.6 lacks fast mode where your requests run, and your Claude Opus 5 or Claude Opus 5.5 code sends `speed: "fast"`? Keeping the setting with the new model leads to an error, so something has to change. You can adopt Claude Opus 5.6 and move the request to standard speed. You can also change the model choice instead and use Claude Opus 5.5.